**Q: How does pricing get presented in the proposal-builder skill's layout? Can I offer the customer a few options?**

You can. In the fallback structure that Anthropic's Small Business plugin gives its proposal-builder skill, the price appears in the sixth section, titled "Investment". The skill says to break the price into lines that the customer recognizes as decisions. Options are not required, but if they are used, the skill wants them presented as clearly labeled tiers, with the recommended tier named so that the customer can see which one the owner suggests.